Seeing three tunnels on screen doesn't mean a Claude Platform organization has seven left. Other workspaces may hold active ones that count toward the same organization-wide cap of 10. They are hidden because MCP tunnels are created in a workspace, and both the Claude Console's MCP tunnels list and the MCP server picker for Claude Managed Agents show the current workspace only.